A backend engineer at a logistics firm is writing a new Model Context Protocol (MCP) server and has bookmarked an old proposal that explains why requests should stand alone. She wants to treat it as her checklist for compliance with the protocol, but a colleague warns her that some details may have moved on.

The colleague is right. That document is SEP-2575, "Make MCP Stateless", a Standards Track proposal created on 2025-06-18 whose status is Final. Once final, it was frozen as a historical record of the design as accepted, and protocol changes made after finalization do not appear in it. She can read SEP-2575 to understand the reasoning, but for the requirements her server must meet, the authority is the current MCP specification together with its changelog.